**Q: My fear with multiagent setups is agents clobbering each other's files. How does Claude Opus 5 do as the coordinator?**

Claude Opus 5 coordinates teams of subagents well. A subagent is a helper agent to which the main model delegates part of a task. Cases of agents overwriting each other's work are few, though "few" doesn't mean none. The model is also effective with writer-verifier patterns, in which one agent produces the work and another checks it.

Watch the bill as well. Claude Opus 5 delegates to subagents more readily than prior models, and delegation multiplies cost and time when it is applied to small tasks. For cost-sensitive workloads, cap delegation, for example with a deterministic limit on how many agents can be launched.